**Q: To keep my loop simple, I was going to stamp `toolset_name` on every tool result I send back when using the computer toolset. That's harmless, isn't it?**

It breaks the rule given in the README of Anthropic's computer-use-best-practices demo (anthropics/claude-quickstarts). With `computer_toolset_20260801`, each member's `tool_result` must carry the same `toolset_name` as its `tool_use`, which is `"computer"` for member calls such as `left_click`. Results for ordinary tools must not carry it. The field therefore has to follow the call being answered. In the demo, `_tool_result_block` does the stamping. It also covers an easily missed case: when a user presses Ctrl-C to interrupt a turn, the loop fills in `[interrupted by user]` results, and `_tool_result_block` stamps `toolset_name` on those member results too.